# Code review: talking to a Claude Managed Agents session in Python

This review covers a helper that uses the Anthropic Python SDK with Claude Managed Agents (beta) on the Claude API. A *session* is a running agent instance inside an environment, and *events* are the messages exchanged between it and the application. The `client`, `agent` and `environment` objects already exist.

```python
session = client.beta.sessions.create(
    agent=agent.id,
    environment_id=environment.id,
    title="Quickstart session",
)

message = {
    "type": "user.message",
    "content": [{"type": "text", "text": "Write hello.py and run it."}],
}

client.beta.sessions.events.send(session.id, events=[message])

with client.beta.sessions.events.stream(session.id) as stream:
    for event in stream:
        if event.type == "agent.message":
            print(event.content)
```

**Session creation: approved.** The parameter names are asymmetric, and this code has them right: `agent` receives the agent's ID, while `environment_id` receives the environment's ID.

**Message shape: approved.** User input travels as an event of type `user.message`, holding a `content` list of blocks, and `send` takes it inside an `events` list after the session ID.

**Ordering: change needed.** The stream should be opened first, and the user event sent once it is open. Move `send` inside the `with` block.

**Event handling: change needed.** An `agent.message` holds blocks in `event.content`, so print `block.text` from the text blocks. Tool calls arrive as `agent.tool_use`, with the tool's name in `event.name`. The loop also lacks an exit; `session.status_idle` means that the agent has finished.

```python
with client.beta.sessions.events.stream(session.id) as stream:
    client.beta.sessions.events.send(session.id, events=[message])
    for event in stream:
        match event.type:
            case "agent.message":
                for block in event.content:
                    if block.type == "text":
                        print(block.text, end="")
            case "agent.tool_use":
                print(f"\n[Using tool: {event.name}]")
            case "session.status_idle":
                break
```